**We already have a hard timeout on our Claude agent. Why bother also telling the model how long it has taken? Or could that message replace the timeout?**

Keep both, because each fails in its own way alone. The timeout is a stop, a limit enforced outside the model that it can't see. When a stop fires by itself, the task ends with no answer. The elapsed-time message is a signal, a count the model sees and paces itself to. A signal by itself doesn't hold when a call stalls, since nothing enforces it. The same pairing applies on the Claude API to call caps with last-call messages, and to `max_tokens` with task budgets.